For the primary thread of a Claude Managed Agents session to ask another model for advice in the middle of a turn, no tool definition is written. This differs from the Messages API, where the advisor is an entry in `tools`. Managed Agents keeps this beta capability in the agent's own configuration: inside the `multiagent` block, the value `{"type": "enabled", "model": ...}`, with the advising model filled in, is assigned to `advisor`.